**Seven privacy regimes compared: the watch list in Anthropic's compliance-check skill**

The legal plugin in Anthropic's knowledge-work-plugins repository includes a skill called compliance-check. After covering the EU's General Data Protection Regulation (GDPR) and California's CCPA/CPRA in detail, the skill names seven more privacy laws to monitor and notes what distinguishes each one.

| Law | Jurisdiction | Oversight or enforcement named | Distinguishing features, per the skill |
|---|---|---|---|
| LGPD | Brazil | National Data Protection Authority (ANPD) | Similar to GDPR; requires appointing a Data Protection Officer (DPO) |
| POPIA | South Africa | Information Regulator | Required registration of processing |
| PIPEDA | Canada (federal) | OPC | Consent-based framework; being modernized |
| PDPA | Singapore | PDPC | Do Not Call registry; mandatory breach notification |
| Privacy Act | Australia | None named | Australian Privacy Principles (APPs); notifiable data breaches scheme |
| PIPL | China | CAC | Strict cross-border transfer rules; data localization requirements |
| UK GDPR | United Kingdom | ICO | Post-Brexit UK version; similar to EU GDPR with UK-specific adequacy |

Two entries are described by their resemblance to GDPR: Brazil's LGPD and UK GDPR. Two are singled out for breach reporting, namely Singapore's PDPA and Australia's Privacy Act. China's PIPL is the entry that mentions data localization, and PIPEDA is the one that the skill describes as being modernized.

These summaries come with the skill's own warning. It assists with legal workflows but does not provide legal advice, and because regulatory requirements change frequently, it says to verify current requirements with authoritative sources.